**Writing our `Cargo.toml` now. We need Bedrock mantle, Claude Platform on AWS and Foundry from Rust. How many features is that, and do the imports match the feature names?**

You need three Cargo features on the Anthropic Rust SDK (beta): `bedrock`, `aws` and `foundry`. The imports, all under `anthropic::platforms`, match in every case but one:

- Amazon Bedrock `bedrock-mantle`: feature `bedrock`, module `bedrock_mantle`.
- Claude Platform on AWS: feature `aws`, module `aws`.
- Microsoft Foundry: feature `foundry`, module `foundry`.

The single `bedrock` feature also turns on the client for Amazon Bedrock `bedrock-runtime`, whose module is plain `bedrock`. Importing `bedrock` therefore gives you the `bedrock-runtime` client, so for mantle be sure to import `bedrock_mantle`.